Files API storage keeps the files that Claude's code execution tool creates there until you delete them. The code execution tool runs Claude's commands in a server-side sandbox container, and the container's own data follows a separate rule, with retention of up to 30 days. A visualization that code execution creates in the Files API therefore remains after that container window and can still be retrieved with `GET /v1/files/{file_id}/content`. Removing such a file is an action the developer takes.